A driver, the class that operates the browser for Claude's browser use tool, is required to describe every open tab and the changes since it last reported. Per tab, that means an ID (`tab_id`), a `title`, a `url`, and a true-or-false `active` flag, packed into `BetaBrowserStateTabEntryParam`. The tab list and the `state_changes` value go into `BetaBrowserState`. With the Anthropic Python SDK's beta toolset class, the method returning that object is `_browser_state`, and it takes a `BetaToolsetCallContext`.

```python
def _browser_state(self, context: BetaToolsetCallContext) -> BetaBrowserState:
    b = self.backend  # your browser automation wrapper
    tabs = [
        BetaBrowserStateTabEntryParam(
            tab_id=t.id, title=t.title, url=t.url, active=t.id == b.active
        )
        for t in b.tabs()
    ]
    return BetaBrowserState(tabs=tabs, state_changes=b.drain_changes())
```